Organizations holding an existing Anthropic commitment can apply it toward a purchase made on the Claude Marketplace when the product is Factory. The listing's words on this point are "If you have an existing Anthropic commitment, you can apply it here." Factory is a Claude-powered autonomous software engineering platform for enterprises, and the Claude Marketplace is the purchasing route that its listing describes under "How to buy Factory."